Writing the prompts yourself, picking the models, setting when the process runs, selecting the transcripts and defining what is done with them: this degree of control comes from building a custom dream. It is an alternative to the Dreams feature of Claude Managed Agents, the research preview on the Claude API in which Claude reviews sessions to curate memory. A worked approach appears in the Claude Cookbook under the title "Dreaming with a dynamic workflow", at https://platform.claude.com/cookbook/managed-agents-cma-dreaming-with-a-dynamic-workflow.